Anyone able to edit a file that a harness pastes into a system message is writing text that Claude follows as if the developer had written it. For editable files or stored memory that the user would not expect Claude to trust, three locations are ruled out: system messages, the text of user messages and, for new conversations, the top-level `system` field. Relocating the text is a matter of safety. A new Claude conversation avoids any later move, which would invalidate earlier thinking, by carrying the text in a `tool_result` block from the beginning.